A music festival's stage-scheduling agent used to plan all three days. Since last week's release it plans Friday and quits. The developer has opened a list of suspects: the prompt, the tool definitions and the effort level. The release also added a token allowance for the whole job.

That allowance should be checked first. It is a task budget, the advisory figure in `output_config.task_budget` that Claude paces against over an agentic loop (Messages API beta, supported models only, header `task-budgets-2026-03-13`). When unexpected refusals or premature stops appear after a budget is added, raise the budget before debugging any other parameter. Claude Opus 5.6 might stop early or shrink the scope when the budget is clearly too small for the work.

In Python, the experiment is a larger `total`:

```python
output_config = {
    "task_budget": {"type": "tokens", "total": 128000},
}
```